**Choosing how much work to stop**

Start by deciding the scope: one call, one script, or everything open on a thread. Claude Managed Agents sessions with async tools (beta) offer a different event for each. A single custom tool call ends with an error `user.custom_tool_result`. A single script on the primary thread can be ended by the agent when you ask in a `user.message`, but the agent might not comply. All open scripts on the threads reached, along with their open calls, end with `user.interrupt`.